The Usage and Cost Analytics API on Claude Platform requires a credential, and the kind of credential depends on the organization type and on the platform in use. Individual accounts have no such credential. Requests to this API read reports and do not call a model, so pulling usage or cost data from it consumes no tokens.